**A coworker sent me this example Claude Platform OAuth assertion payload. Can I hardcode the `aud` from it?**

```json
{
  "iss": "https://idp.example.com",
  "sub": "workload:prod:claude-integration-backend",
  "aud": "https://auth.claude.com",
  "iat": 1791230000,
  "exp": 1791230300
}
```

Check your app's settings first. In Claude Platform OAuth (beta), `aud` must be your app's own **Expected audience**, which you find on the app's **Client authentication** tab. Use `https://auth.claude.com` only if that is the value shown there.

The shape is right to copy. A client assertion, the JWT your identity provider signs to authenticate your app, must contain these five claims: `iss` (the provider's issuer URL), `sub` (your back end's subject), `aud`, `iat` (issue time) and `exp` (expiry). This example expires 300 seconds after it was issued.